**Running your own dataset through a Managed Agents analyst**

Getting a narrative HTML report on a new spreadsheet export does not mean rebuilding the analyst. Point the upload step at the new CSV and run the remaining steps again: a session mounts the file, the event stream shows progress live, and the finished report is downloaded. The environment and agent come before the upload and carry over unchanged. This sequence, written in Python around `client.beta.files.upload`, `client.beta.sessions.create`, `client.beta.sessions.events.stream` and `client.beta.files.download`, is the end-to-end data analyst flow for Claude Managed Agents in the Claude Cookbook.